Notion, the collaborative AI workspace, had about 18,000 Claude agents created by its customers three weeks after it launched a feature called External Agents. In a Q&A with Anthropic, Notion product manager Eric Liu said those agents had done about 140,000 steps so far. He added that the company was "pleasantly surprised by how quickly it ramped up, with very little marketing," and that a large percentage of people creating agents in Notion were by then creating Claude agents.